Run 2 of the Claude Code Migration Kit is the evidence that the kit's RULEBOOK.md template gives for its error-recovery rule, which forbids translating allocation-failure returns and structural-error returns to one target construct. According to the template, Run 2 collapsed the two kinds of return and got wrong error positions. The rule sweep that followed fixed three more sites that no test covered.